A solo developer has a flashcard generator for language learners, written with the official OpenAI SDK for Python. He wants to see Claude's cards this afternoon without learning a new client library.

The OpenAI SDK compatibility layer lets that SDK talk to the Claude API after three edits. He points the base URL at `https://api.anthropic.com/v1/`, swaps his OpenAI key for a Developer API key from the Claude Console, and names a Claude model in the request.

```python
import os
from openai import OpenAI

client = OpenAI(
    api_key=os.environ.get("ANTHROPIC_API_KEY"),
    base_url="https://api.anthropic.com/v1/",
)
response = client.chat.completions.create(
    model="claude-opus-5-6",
    messages=[{"role": "user", "content": "Write five Spanish flashcards."}],
)
```

A personal or service account key scoped to the organization also requires the `anthropic-workspace-id` header on every request. The layer is mainly meant for trials like this one, so he should review its limitations before relying on particular fields.